**Are the four Claude for commerce demo storefronts the same shop with different logos?**

They differ in function, and each runs on fictional data.

- **Retail** uses the built-in components for search, comparison, plans, cart, checkout, and memory.
- **Travel** brings date-bound inventory and an itinerary component.
- **Telecom** has account context, a plan matrix, and fee disclosures authored by the server.
- **Entertainment** includes timed holds, waitlists, transfers, a venue map, and all-in fee disclosures.

These storefronts are the customer side, where the shopping agent works. Each example also includes a merchant portal for the people running the store. Pick the one whose inventory resembles yours as a starting point for your fork.